**Questions from a planning meeting about Claude's thinking feature**

A team considering thinking, the Claude Platform feature that lets Claude reason before it answers, raised these questions.

*Is it production-ready on our cloud?*
Thinking is stable on the Claude API, Microsoft Foundry, and Claude Platform on AWS. It is also stable on Amazon Bedrock, bedrock-runtime included, and on both forms of Claude Models on Google Cloud, Anthropic managed and Google managed.

*What is its data retention status?*
It is eligible for zero data retention (ZDR), and Covered Models are subject to restrictions.

*Which version 4 models support it?*
Six do: `claude-opus-4-8`, `claude-opus-4-7`, `claude-opus-4-6`, `claude-opus-4-5-20251101`, `claude-sonnet-4-6`, and `claude-haiku-4-5-20251001`.

*And the rest?*
The Opus options are `claude-opus-5`, `claude-opus-5-5`, and `claude-opus-5-6`. Sonnet offers `claude-sonnet-5`, `claude-sonnet-5-5`, and `claude-sonnet-5-6`, and Haiku offers `claude-haiku-5-5`. The supported Fable models are `claude-fable-5`, `claude-fable-5-1`, and `claude-fable-5-2`. For Mythos, the list is `claude-mythos-preview`, `claude-mythos-5`, `claude-mythos-5-1`, and `claude-mythos-5-2`.

*Our answers from `claude-opus-5-6` are good, but we want them sooner. Should we change the thinking settings?*
Fast mode is the feature for getting the same response written sooner. Adjusting thinking suits other needs, such as shallow answers to hard questions or paying for more reasoning than routine requests require.

*Does our output limit need to change?*
Check it. In the Messages API, thinking is counted against `max_tokens`, so a value chosen only for the length of the answer leaves out the space that the reasoning takes.